A research-assistant product on Claude Opus 5.5 already sends a beta value with its production requests. Its developer wants diagnostic runs to resemble real traffic and was about to edit a test script to hard-code the headers.

No edit is needed with `drop_block_probe.py`, the probe for preserved thinking (the Claude API check that ties a `thinking` block to the conversation before it). The probe always sends `thinking-binding-controls-2026-08-01` by itself. Any other beta that production requests carry goes on the command line with `--beta <value>`:

```text
python3 shared/preserved-thinking-migration/drop_block_probe.py --self-test --model <the target model id> --yes --beta <value>
```

On the Claude API the bare self-test command, without `--beta`, is enough. The developer adds the flag only for the product's own extra beta value.